Amara builds a token-usage dashboard for her company's support bot, and its totals come out too high. Her query sums every attribute that has "tokens" in its name.

That query counts tokens twice. On the OpenTelemetry spans (per-request trace records) from the Anthropic Python SDK, `gen_ai.usage.input_tokens` equals `usage.input_tokens + cache_read_input_tokens + cache_creation_input_tokens` from the Message object. It therefore already includes the cache attributes, which she must not add again:

- `gen_ai.usage.cache_read.input_tokens`
- `gen_ai.usage.cache_write.input_tokens`
- `anthropic.usage.cache_creation.ephemeral_5m_input_tokens` and `ephemeral_1h_input_tokens`

Output works the same way. Reasoning (thinking) tokens, reported in `gen_ai.usage.reasoning.output_tokens`, are part of `gen_ai.usage.output_tokens`. For totals, Amara sums only `gen_ai.usage.input_tokens` and `gen_ai.usage.output_tokens`, and she charts the cache and reasoning attributes as breakdowns. The tracing is in beta, so these names can change between versions.